**`speed`**

`speed` selects the inference speed mode for a request in a Claude API beta Message Batch (`POST /v1/messages/batches`). It is optional, lives in the request's `params`, and takes `"standard"` or `"fast"`. The `"fast"` mode enables high output-tokens-per-second inference. Some models require the `fast-mode-2026-02-01` beta header whenever `speed` is `"fast"`.

```json
{"speed": "fast"}
```